Prompts sent to Claude, the responses that come back, and the model's reasoning can land in a bucket you own and still be unreadable to everyone on your team. They arrive encrypted in Anthropic's format. This is how Enterprise Frontier Safeguards (EFS) works, the beta Zero Data Retention offering for eligible organizations, and the term for this encrypted content is Sealed Safety Data.